# Troubleshooting: Claude Tag doesn't answer in a Slack group DM

You mentioned `@Claude` at the top level of a Slack group DM (a direct message among several people) and didn't get an answer to your request. What you see usually identifies the cause.

**"Group DMs aren't supported yet. Try a channel or a 1:1 DM instead."**
Who is in the group DM, or how Slack shares it, keeps Claude from answering.

**"Your Claude admin has disabled sending direct messages to Claude."**
An admin turned off direct messages, and that setting covers group DMs too. Ask in a channel, or ask your admin about turning direct messages on.

**"Claude doesn't respond in channels that include guests."**
A Slack guest is in the group DM, and your admin's guest setting keeps Claude from replying. Start a group DM without the guest, or ask your admin about the guest setting.

**"Claude is disabled in this channel."**
An admin turned Claude off for the workspace. Ask your admin about turning it on for the workspace.

**"This workspace only lets people with a connected Claude account work with me."**
Only you can see this notice. An admin restricted who can use Claude. Connect your Claude account, then send your message again.

**No reply and no notice**
Two causes produce silence. Claude may not be in the group DM, in which case you start a new group DM that includes Claude. Alternatively, your workspace may use the earlier Claude in Slack, in which case you ask your admin to move the workspace to Claude Tag.